`usage`, the fourth value returned by the Python evaluation function in Anthropic's ticket routing guide, carries the input and output token counts of the Claude API call. The function assigns it from `message.usage` ahead of the `stop_reason` check, so it exists even on the refusal path. That ordering matters because some refusals are billed. A declined ticket yields an empty summary, an empty intent, `False` for correctness and the call's usage.

```python
usage = message.usage
if message.stop_reason == "refusal":
    return "", "", False, usage
```